**Reading the response after registering a customer**

Kenji is writing the code that runs after his legal-research product registers a new subscriber with the Claude API. He needs to know which value to save and how to recognise it among the other identifiers in his logs.

`POST /v1/user_profiles` returns a `UserProfile` object, the record of an entity the platform serves. Its `type` is always `user_profile`. Its `id` is the profile's unique identifier and is prefixed `uprof_`. Its `created_at` gives the time the profile was created, in RFC 3339 format. With the other fields omitted, the response looks like this:

```json
{
  "type": "user_profile",
  "id": "uprof_...",
  "created_at": "2026-10-01T14:05:00Z"
}
```

Kenji saves `id`, because Messages, Message Batches and token counting requests can send it in the `anthropic-user-profile-id` header to attribute a request to that subscriber.